`invalidAccounts` is where Schwab tools that take several accounts list any account they couldn't read. The Schwab read rules in Anthropic's Claude for Financial Advisors plugin tell Claude to name those accounts in `notes` by masked number and never to fill their fields from another account. A companion rule covers Schwab lists that come back one page at a time. Claude reads every page before filling a field from such a list, and says in `notes` if a page couldn't be read.